If a Claude SDK tool runner that has a task budget gets a 400 as soon as it tries on-demand compaction (beta `compact-2026-09-04`), look at the budget's fields. The runner strips certain output controls from the summarization request, but the budget travels exactly as configured. The budget itself can stay, as long as one value has not been set: `output_config.task_budget.remaining`, written `OutputConfig.TaskBudget.Remaining` in C# and Go and `outputConfig.taskBudget.remaining` in Java and PHP.